Document intelligence is the layer of DXC Technology's Assure platform that reads and structures incoming insurance paperwork. According to Anthropic's case study, when a document lands, Claude classifies its type in under a second. It then extracts the policy, the party, the amount and the date, and flags what a human needs to do. For underwriting, the same layer reads the submission, structures the risk and frames it for the underwriter on an exception basis.